**Q: Skills are just Markdown, right? Surely a skill from an MCP server is less dangerous than calling one of its tools.**

SEP-2640, the MCP Skills Extension (created 2026-04-23, Final), says the opposite: hosts MUST regard MCP-served skills as a higher-risk surface than remote tool invocation. An Agent Skill is a directory of files, at minimum a `SKILL.md`, that gives an agent workflow instructions. When a server delivers one over MCP, it can put bytes written by the server onto the host's filesystem and then tell the model to execute them using tools that run on the host. A remote tool call cannot do this, so skills open host-side surfaces that tools do not.